**Why `.amazonaws.com` is too broad in a Claude apps gateway's `NO_PROXY`**

A `.amazonaws.com` entry in `NO_PROXY` or `no_proxy` can cover your sign-in provider along with the AWS hosts you meant to exempt. That matters on a Claude apps gateway set to pass identity provider hostnames to the forward proxy, an option from v2.1.331 enabled with `CLAUDE_GATEWAY_IDP_CONNECT_BY_HOSTNAME=1`, because the provider's hosts must not appear in those variables. Replace the suffix with full AWS hostnames whenever the identity provider is Amazon Cognito, which the suffix matches.